**Q: Does an MCP App need a directory listing before its entry points work in Claude?**

Not necessarily. If your MCP server is used as a custom connector, meaning someone added it to Claude by entering its URL, entry points for its MCP App need no listing at all.

The rule is stricter for a directory connector, a server listed in Anthropic's directory after review. Its MCP App's entry points work only when the listing is Verified, so an unverified listing doesn't get them. In both cases, entry points function only where they are available.